**`cluster.identity.oidc.issuer` in `aws eks describe-cluster`**

`cluster.identity.oidc.issuer` is the query that pulls an EKS cluster's OIDC issuer URL out of `aws eks describe-cluster`. Every EKS cluster has its own unique issuer. For Claude API Workload Identity Federation with projected service-account tokens, this URL is registered as the federation issuer. The output resembles `https://oidc.eks.us-west-2.amazonaws.com/id/6FA42E7BFDE8549CB...`.

```bash
aws eks describe-cluster \
  --name <cluster-name> \
  --query "cluster.identity.oidc.issuer" \
  --output text
```